# Handover note: the `auth` block you are inheriting

You are taking over our self-hosted Claude Managed Agents server on Kubernetes. Sign-in is configured in the `server.config` value of the server Helm chart.

**Where the settings live.** Single sign-on has two settings, `auth.issuers` and `auth.refuse_server_api_key`. Both are file-only, so there is no environment variable to look for. The first lists the OpenID Connect issuers whose tokens the server accepts, and it has no default.

**The server API key.** We left `auth.refuse_server_api_key` at its default, `false`, because our maintenance scripts run admin CLI commands that take the key. With `true`, the server refuses the key on every route and each of those commands fails. That value also needs at least one issuer.

**Issuer names.** Our two entries are called `workforce` and `partners`. The `name` field is required. You will see it as the issuer's label in log lines, and the server records it as part of the creator of every resource.

**Terminal login.** The `workforce` entry carries `login_client_id`, the client ID of the application that terminal login uses. Do not add the field to `partners`, since only one issuer can set it. We never set `login_scopes`, so the login asks for `[openid]`. If you add scopes, put them in `workforce`, because `login_scopes` depends on `login_client_id`.

**Signing keys.** The `partners` entry sets `jwks_file`, the path of a JSON Web Key Set file. The server reads that issuer's keys from the file and never contacts it. For `workforce`, the server fetches keys over the network. Our outbound rules admit two hosts for it: the one in `issuer_url`, and the `jwks_uri` host named in the issuer's discovery document. Keep both.